**Q: If I destroy an `anthropic_skill` resource, the old published versions go too, right? Not just the latest one?**

Right. Destroying an `anthropic_skill` resource in the Anthropic Terraform provider deletes the Claude skill and every published version of it. Replacement has the same effect as destruction: all published versions are deleted.

Two edits cause a replacement: changing `display_name`, and changing the `name` in `SKILL.md` together with its directory. Otherwise, changing a file publishes a new version. The `deletion_protection` argument guards against both destroying and replacing. It defaults to `true`, and Terraform refuses either operation until you set it to `false` and apply that change.